**Q: My understanding is that in Canopy you rename an issue by clicking its summary, typing, and clicking elsewhere to save. Correct?**

That matches the specification. The Canopy build plan (`prompts/canopy/BUILD_PLAN.md`, from Anthropic's archived `riv2025-long-horizon-coding-agent-demo` repository) lists inline editing among the quick actions for its JIRA-like app, worded as "click to edit summary, click away to save".

The other quick actions are similarly short. A dropdown in a card or row changes an issue's status, clicking an avatar reassigns the issue, and a + button in column headers adds a new one. The plan also calls for keyboard shortcuts throughout the app.